Until migration to usage-based billing, three things hold steady for Claude Enterprise organizations on the older model: the kinds of seats they have, the usage limits attached to those seats, and the options they have for usage credits. This stability covers seat-based Enterprise plans that use Standard and Premium seats. It lasts only so long, because such an organization cannot carry that billing model past its next contract renewal.